**Why code-like words aren't underlined in a Claude Code prompt**

A flag like `--verbose`, a command like `/help`, a file path, a URL, or an `@` mention gets no typo underline in the Claude Code input box. Neither does backticked text, or a word that has an underscore, a digit, or a capital letter past its first character. Text in Thai, Lao, Khmer, Myanmar, Chinese, Japanese, or Korean goes unmarked as well. These exclusions are part of how Claude Code's spell checking, enabled through `spellcheck`, works.